**`CLAUDE_CODE_RESUME_SHOWS_CUT_OFF_CALLS` in Claude Code**

`CLAUDE_CODE_RESUME_SHOWS_CUT_OFF_CALLS` controls what happens to interrupted tool calls when `CLAUDE_CODE_RESUME_INTERRUPTED_TURN` continues a turn that ended early. Set to `1`, it keeps those calls in the turn and marks them as cut off. Left unset, they can be dropped before the turn continues. The setting is not a guarantee: calls to subagents, skills, workflows, and tools that wait on a person are examples that can still be dropped. It requires Claude Code v2.1.309 or later.

```bash
export CLAUDE_CODE_RESUME_INTERRUPTED_TURN=1
export CLAUDE_CODE_RESUME_SHOWS_CUT_OFF_CALLS=1
```